**Q: Claude Messages API: one turn has several tool calls, one of them a long build. Everything stalls until the build ends. Why, and what fixes it?**

With ordinary tool use, Claude receives none of a turn's tool results until the slowest call returns, so the build holds up the fast calls too. Async tools remove that stall. Your application answers the build call immediately with a `tool_result` whose `status` is `"running"` and sends the real outcome later. While the build runs, Claude can call your other tools, tell the user what's happening, and answer the user's next message. The feature also requires the wait tool in `tools`, which Claude calls once it has nothing left to do or say before a result arrives.